The Pilot phase of a Claude rollout has three exit criteria. Weekly active users are above 70% by week 4. Each pilot department has multiple repeatable use cases that are validated and documented. Champions, the departmental adopters who lead enablement, are willing and briefed to run a workshop for their teams. Between the pilot and the broad rollout, the things that usually change are the governance posture, new connectors cleared by security, and new departments onboarding with their own champions.